A valid key can still produce a `401` from an LLM gateway when Claude Code sends it in a header that the gateway ignores. Claude Code chooses the header from where the credential was set. A gateway that reads `Authorization: Bearer` needs the credential in `ANTHROPIC_AUTH_TOKEN`, while one that reads `x-api-key` needs it in `ANTHROPIC_API_KEY`. A credential supplied through `apiKeyHelper`, the option for keys that rotate or come from a vault, travels in both headers.